The platform team behind a podcast transcription service keeps every AWS resource in one configuration file, each written as its full Amazon Resource Name (ARN). A developer adding episode summaries with Claude Haiku 5.5 on Amazon Bedrock has written a small helper that strips the long name down to a short ID before each call.

The helper can be deleted. On Bedrock's `bedrock-runtime` endpoint, a model is normally called by its inference profile ID, which is a routing prefix plus the base model ID. The profile's full ARN is accepted in place of that ID. It takes this form:

```text
arn:aws:bedrock:{region}:{account-id}:inference-profile/{inference-profile-id}
```

For Claude Haiku 5.5 with the `us` prefix in `us-west-2`, the entry becomes the following, with the team's account ID filled in:

```text
arn:aws:bedrock:us-west-2:{account-id}:inference-profile/us.anthropic.claude-haiku-5-5
```

The developer passes that value where the inference profile ID would go.